The `model` field of a Claude Managed Agents agent accepts any Claude 4.5-family or later model. It can be a string, such as `"claude-opus-5-5"`, or an object, such as `{"id":"claude-opus-5-5", …}`. The object form has three optional settings. `speed` takes `"fast"` for fast mode, on Opus 5.5, Opus 5 and Opus 4.8 only. `effort` takes `low`, `medium`, `high`, `xhigh` or `max`. `inference_geo` takes `"us"` or `"global"`. The response stores the object with defaults filled in, namely `speed: standard` and the model's default `effort`.